**Q: Event-level stream watchdog in Claude Code: do I have to enable it per provider?**

You don't. When `CLAUDE_ENABLE_STREAM_WATCHDOG` is unset, the event-level streaming idle watchdog, which closes a streaming connection that has stalled, is active by default for all providers. The variable exists so you can override that: `0` force-disables the watchdog and `1` force-enables it.

How long it waits is controlled separately by `CLAUDE_STREAM_IDLE_TIMEOUT_MS`, in milliseconds, with a floor of `300000` when you set it yourself. Keep in mind that other stall timers run alongside this one. The byte-level watchdog, for instance, has its own switch, `CLAUDE_ENABLE_BYTE_WATCHDOG`.

To turn the event-level watchdog off for every launch, put it in `~/.claude/settings.json`:

```json
{
  "env": {
    "CLAUDE_ENABLE_STREAM_WATCHDOG": "0"
  }
}
```